**`defer_loading` with mid-conversation tool changes**

`"defer_loading": True` is set on an entry in the Claude API's `tools[]`, alongside `name`, `description` and `input_schema`, as in this Python definition:

```python
{"name": "get_forecast", "description": "Get 5-day forecast",
 "input_schema": {"type": "object", "properties": {"city": {"type": "string"}}},
 "defer_loading": True}
```

With the mid-conversation tool changes beta (header `inline-tools-2026-09-15` or `mid-conversation-tool-changes-2026-07-01`; models such as Claude Opus 5.6, not Claude Sonnet 5), a deferred tool is known to the request. It is not loaded into the model's context until a `tool_addition` block, sent in a system message, surfaces it.